**Q: A colleague told me Wedia's clients got 70% better at finding images once Claude was added. Is that number real, and who's claiming it?**

A: Your colleague has the number right. It appears in Anthropic's case study on Wedia Group, and it comes from Wedia's clients, who reported a 70% improvement in their ability to quickly find relevant images after Wedia integrated Claude into its digital asset management platform. Finding images was the problem Wedia set out to solve; its CTO, Olivier Grenet, said "The real issue is finding the image." The 70% figure is separate from the case study's 90% figure, which measures the reduction in metadata generation time.